**From a UI description to an engineering hand-off**

A product manager can describe an interface in words and receive a working interactive prototype. Reviewers then leave inline comments right on the canvas, and Claude can be asked to make those changes. When the design is ready for engineers, its design intent can be exported to Claude Code or to the development workflow the team already uses. The tool behind this sequence is Claude Design, which also builds single-page microsites and landing pages.